# Following Tome's method for approaching a target account

Tome's AI sales assistant, built on Claude, rests on a particular view of how to judge whether a prospect needs a product. The steps below follow that view as Anthropic's customer case study on Tome describes it. A target account is a company that the rep wants to sell to.

**1. Look past simple intent signals.** Intent signals are events that hint at buying interest, such as job changes or website visits. The case study describes Tome as moving beyond them to uncover true strategic alignment between companies and products.

**2. Get oriented and find the initiatives.** Claude generates a concise summary of the account and identifies its key strategic initiatives. Tome executive Sarin Devraj explained that what signals whether a company needs your product is the overall strategic initiatives happening at that business.

**3. Position the product.** Claude recommends how to position the product based on the initiatives it found. Ves Stoyanov, Head of AI at Tome, said that the most important advantage Claude showed over other models in Tome's evaluation was the higher quality of its sales strategies, which were "more coherent and actionable." He called Claude the winner for helping reps strategize how to approach target accounts. The case study does not name the Claude version tested.

**4. Choose whom to contact.** Claude suggests key decision makers at the account.

**5. Write to the account's priorities.** Claude's insights let the rep reach out with messaging relevant to the account's most pressing priorities. The emphasis throughout Tome's approach is on extracting and synthesizing insights rather than just generating content.